Spending more on the opening attempt did not clearly solve more tasks when Claude Opus 5.5 failures were going to be retried at `high` effort anyway. On Anthropic's SWE-bench Pro coding subset, re-running `high` on its own failures cost $0.31 USD and solved 96.9%. That rate falls inside both the 96.0% to 97.1% range from starting at `medium` (about $0.24 USD) and the 96.4% to 97.5% range from starting at `low` (about $0.17 USD). These are Anthropic's escalation figures, computed task by task, and `low` first was the cheapest of the three.